`client.beta.files.list` accepts a `scope_id` filter that lists the files of a Claude Managed Agents (beta) session. The filter requires the beta header `managed-agents-2026-04-01`, and `client.beta.files` does not add that header, unlike namespaces such as `client.beta.sessions.*`. In TypeScript with the Anthropic SDK, the header goes in `betas`, with `session` being the session object:

```typescript
client.beta.files.list({
  scope_id: session.id,
  betas: ["managed-agents-2026-04-01"],
});
```